**Per-message effort: changing effort without losing the cache**

Per-message effort is the Claude API option for adjusting effort partway through a conversation while keeping the prompt cache. The top-level effort setting behaves differently. It is part of the prompt that is cached, as is `thinking.type`, so altering either one can make cached content stop matching. Both should hold the same value from the first request of a conversation to the last.